**Is there a Claude apps gateway setting to let in users whose email is marked unverified? They're getting "Sign-in could not be completed."**

No. When `email_verified` is explicitly `false`, the Claude apps gateway always rejects the sign-in and offers no override. You have to fix the verification at your identity provider (IdP).

Confirm that this is the cause first, because `/oauth/callback` shows the same message when the email domain is rejected or when validation of the id_token (the IdP's token carrying the user's claims) fails. Check `allowed_email_domains`, and check that the IdP returns a verified `email` claim. If your IdP emits email under a different claim name, set `oidc.email_claim`.